**Q: For our team repo I want Claude Code to run npm scripts freely, check before pushing, and stay out of `.env` and `secrets/`. What does that look like, and is it airtight?**

Commit this in `.claude/settings.json`:

```json
{
  "permissions": {
    "allow": ["Bash(npm run *)"],
    "ask": ["Bash(git push *)"],
    "deny": ["Read(./.env)", "Read(./.env.*)", "Read(./secrets/**)"]
  }
}
```

It runs npm scripts without asking, confirms before git push commands, and denies reads of env files and the secrets folder.

It isn't airtight, because rules match the command and path as written. `Bash(git push *)` doesn't match `git -C . push`. Some Bash commands can still read a file covered by a `Read` deny rule, for example `grep -r` run from the directory containing it. The allow rule also waits until each person trusts the folder itself, while ask and deny rules apply in every session.